**A new rule for Claude, ten turns in**

Ten turns into a session with Claude Opus 5.5, a developer's app needs Claude to start answering in bullet points. Adding that rule to `system` would change the prefix (the content ahead of the existing thinking blocks) and fail the prefix check on this preserved-thinking model. Appending the rule at the end of `messages` avoids that. Since the developer wrote the instruction, and it isn't text other people can edit, which gets different handling, the right vehicle is a system message: an entry with `role: "system"`.